The upgraded project's ID is the one to use for tagging new work after a classic claude.ai project is upgraded to the new projects experience. New work runs in the upgraded project. The project tag endpoints (beta) still accept the classic ID, but a tag set with it after the upgrade stays on the classic project and is not passed to the upgraded one.